`anthropic.TextBlockParam` is the element type of `System` in the Claude Go SDK, so a system prompt is written as a slice of text blocks. A block can carry `CacheControl`, the prompt caching marker, and placing it on the final block caches the request's tools and system prompt together.

```go
System: []anthropic.TextBlockParam{{
    Text:         longSystemPrompt,
    CacheControl: anthropic.NewCacheControlEphemeralParam(),
}},
```

Here the slice has one block, which is also the last, and the marker uses the default 5-minute TTL (time to live).